**I was told the 5.6 Claude models on Foundry are all Hosted on Anthropic only. Is that so for Sonnet?**

No, that description fits just one of them. Claude Sonnet 5.6 on Microsoft Foundry has both hosting options, Hosted on Anthropic and Hosted on Azure. Claude Opus 5.6 is the model limited to Hosted on Anthropic. Before picking Hosted on Azure for Sonnet 5.6, look at the server-side tools you need, because that hosting option carries only the basic versions of two of them: `web_search_20250305` for web search and `web_fetch_20250910` for web fetch.